A finance analyst, Amara, loads skill statistics into a spreadsheet to set money figures beside each skill. Her import script treats those columns as JSON numbers and rejects them.

The Claude API's Get Skill Usage endpoint (`GET /v1/organizations/analytics/skills`) includes three such fields in each row: `attributed_list_price`, `estimated_overage_spend` and `currency`. In Anthropic's example response all three are quoted strings, unlike count fields such as `invocation_count`, which are numbers:

```json
{
  "attributed_list_price": "attributed_list_price",
  "currency": "currency",
  "estimated_overage_spend": "estimated_overage_spend",
  "invocation_count": 0
}
```

The string values shown are placeholders. Amara's script should accept these three fields as strings and keep `currency` next to the two amounts. Her organization needs a Claude Enterprise plan and an API key with the `read:analytics` scope.